# Troubleshooting: browser panes and gateway connectors after Claude Desktop v5.11492.0

This entry applies to third-party (3P) deployments of Claude Desktop, those running on the organization's own model provider, after the update of 2026-11-12.

**Symptom: a site no longer loads in the built-in browser or a preview pane.**
Version 5.11492.0 made a breaking change: these panes began sending a client certificate only to sites listed in `builtinBrowserClientCertificateHosts`, a key added in the same release. With `builtinBrowserEnabled` on, a site that requires a certificate stops loading there until an administrator lists it. If a proxy asks for a certificate on every site, use `*`.

**Symptom: the affected person can't add the site.**
Nothing but machine-wide device management can set this key. Timing also matters in two cases: on Linux, and where it would be the only key in a Windows policy, it should be added after the update.

**Symptom: a connector on a Claude apps gateway is disconnected.**
The certificate change did not affect gateway or connector connections, so editing the host list is the wrong fix. A separate change in this release meant that some people had to reconnect their gateway connectors once. It could happen on a computer login shared by several people, or on a login that used another sign-in method before the gateway. Reconnect the connector.

**Symptom: the Browser pane in the Code tab has no Minimize button.**
The release added Minimize to the Code tab's Terminal, Browser and side chat panes, but the Browser pane has it only when `builtinBrowserEnabled` is on.

**Not a fault: a reply shows a diagram in place of code.**
The same version added Mermaid diagrams for `mermaid` code blocks in replies and Markdown file previews, in Chat, Cowork and the Code tab.